**Q: What does the `claude-api` skill actually know about the Messages API?**

The `claude-api` Agent Skill equips Claude with several kinds of Messages API reference material:

- SDK documentation for your language: installation, quick start, common patterns and error handling.
- Tool use (function calling) guidance, including the beta tool runner where it is available.
- Streaming patterns for chat UIs and incremental display.
- Offline batch processing at 50 percent cost.
- Current model IDs, context window sizes and pricing.
- Common pitfalls when integrating with the API.

Prompt caching is covered too. That guidance addresses prefix-stability design (keeping the start of a prompt unchanged), placement of cache breakpoints, and a silent-invalidator audit, which looks for things that quietly invalidate the cache.